**Top-level `cache_control` on turn 1 only?**

*Python SDK, Claude message threads. Set `cache_control` at creation and skip it afterwards, like `system`?*

No, repeat it. In message threads (beta), `system` and `tools` are create-only, but the top-level `cache_control` is a fixed field: every request sends it with the same value. A different value returns a 400 error with the code `thread_fingerprint_mismatch`.

```python
second = client.beta.messages.create(
    model="claude-opus-5-6",
    max_tokens=1024,
    cache_control={"type": "ephemeral"},  # same value as on the create request
    messages=[{"role": "user", "content": "Now list the next steps."}],
    thread={"type": "continue", "previous_message_id": first.id},
    betas=["message-threads-2026-08-12"],
)
```

Here `first` is the create request's response. The API places the breakpoint on the last cacheable block of each request's `messages`, so every turn reads the earlier conversation from the cache and writes the new turn to it. Nothing is cached until the conversation, with `system` and `tools`, reaches the minimum cacheable length.